**Fourteen models that can operate a browser**

Claude Opus 5.6, 5.5, 5, and 4.8; Claude Sonnet 5.6, 5.5, and 5; Claude Haiku 5.5; Claude Fable 5.2, 5.1, and 5; and Claude Mythos 5.2, 5.1, and 5 can all work with webpages through a Messages API request. This set of fourteen applies on Microsoft Foundry (hosted on Anthropic), on both the Anthropic managed and Google managed versions of Claude Models on Google Cloud, and on the Claude API. The feature they support is the browser use tool, `browser_toolset_20260801`.